A project's good reputation is no reason to expect it to be free of unused code that attackers can reach by default. Even codebases with heavy auditing and high quality ship such code, says the Claude Security plugin's attack-surface-analysis skill, so Claude is told to presume the target has it as well. The instruction appears in stage 1 of that skill's pipeline, Default Attack Surface Reduction.